**`custom_tool_use_id` on a streamed result (Managed Agents, Rust)**

`custom_tool_use_id` links a `UserCustomToolResult` event to the custom tool call that it answers. In a Claude Managed Agents (beta) stream, the server's result may come earlier than the `AgentCustomToolUse` event itself. A Rust client therefore removes the ID from its map of approved, waiting calls and adds it to a set of answered IDs. A guard arm placed ahead of the normal handling ignores calls found in that set.

```rust
// Event = BetaManagedAgentsStreamSessionEvents; closed: HashSet, approved: HashMap
Event::AgentCustomToolUse(call) if closed.contains(&call.id) => {}
Event::UserCustomToolResult(result) => {
    approved.remove(&result.custom_tool_use_id);
    closed.insert(result.custom_tool_use_id);
}
```